**Q: I keep seeing "Code with Claude" mentioned. Is it a product, a course, or something else?**

Code with Claude is a series of developer events hosted by Anthropic. Each event lasts a day and combines three things: hands-on workshops, live demos of new capabilities, and conversations with the teams behind Claude. Anthropic scheduled the events in San Francisco, London and Tokyo, and offered two ways to take part. People could apply for an in-person seat in one of those cities, or register to watch the livestream from anywhere.